# Which server settings does your self-hosted Claude Managed Agents application need?

A freshly installed self-hosted Claude Managed Agents server has five features turned off. Answer these questions before you create any agents, and configure the setting for each "yes".

**Does an agent name an MCP server?** Set up MCP servers. Until then, the server won't save that agent.

**Do sessions work on a Git repository?** Set up Git repositories. Without the setting, you can't create a session with a `github_repository` resource.

**Do you store credentials as environment variables?** Set up environment variable credentials. Creating an `environment_variable` credential isn't possible before that.

**Do agents use the web?** Set up web tools, and check how each agent gets them:

- An agent that names a web tool and leaves it on can't be saved before setup, so you notice the gap.
- An agent with the default toolset runs without web tools and produces no error, so the gap is easy to miss.

Web tools also depend on your inference provider, as does fast mode. Check the provider as well as the setting.

**Does the application upload files?** Set up the Files API, since uploads are impossible until you do. Some limits remain after setup:

- Clients can't download uploads.
- Workers that you start yourself don't get files.
- On Kubernetes, sandboxes get files only after you also turn on copying.

A design in which a client uploads a file and later downloads that upload needs to change, because the setting doesn't enable it.